**Q: I assumed that going back to an earlier Claude Agent SDK session would roll my files back to how they looked then. The agent's edits are still there. Bug?**

That is expected behavior. A session in the Claude Agent SDK persists the conversation, meaning the prompts, tool calls, tool results and responses. It does not persist the filesystem. Returning to a session restores what the agent knows, but it does not snapshot or undo what the agent wrote to your files.

The feature you are looking for is file checkpointing. Use file checkpointing when you want to take snapshots of the file changes an agent made and revert them. Use sessions when you want the agent to keep its conversational context.